Picking a provider comes first, followed by entering issuer settings, JWT match conditions, and names for a service account and a federation rule. An optional issuer verification is next, and a connection test comes last. By the end, one flow has produced the issuer, service account and rule that a workload needs to federate with the Claude API. Teams that prefer code can manage those resources with the Admin API. The guided Claude Console route for Workload Identity Federation is the **Connect workload** wizard at `platform.claude.com/keys/workload-identity`.